To show how many tokens, tool uses and milliseconds a running subagent or background task has consumed, a TypeScript Agent SDK application listens for system messages whose `subtype` is `"task_progress"`. They arrive periodically, and `usage.total_tokens`, `usage.tool_uses` and `usage.duration_ms` hold the numbers. `task_id` and `description` are always present, while `run_id` (Agent SDK v0.3.292 or later), `tool_use_id`, `subagent_type`, `last_tool_name` and `summary` may be missing. The type is named `SDKTaskProgressMessage`.

```typescript
import { query } from "@anthropic-ai/claude-agent-sdk";

for await (const message of query({ prompt: "Review this repository" })) {
  if (message.type === "system" && message.subtype === "task_progress") {
    console.log(message.task_id, message.description, message.usage.total_tokens);
  }
}
```